Once a Zoom Virtual Agent engagement has been started or shown, the web or mobile host app responds to events through the callbacks it registered after the SDK became ready. The Zoom plugin, a partner-built Claude plugin, names four such events in its virtual-agent skill. One pair is `open` and `close`, and the other pair is `engagement_started` and `engagement_ended`.